**`str_replace` handler: replace all occurrences, or only the first?**

Neither when there are several. An implementation of Claude's text editor tool should make sure each `str_replace` matches exactly one location in the file, which avoids unintended edits. The `old_str` value must match exactly, whitespace and indentation included. Count the matches before writing. With one match, apply the edit and confirm it. With more than one, return an error in the `tool_result` that asks Claude for more context:

```json
{
  "type": "tool_result",
  "tool_use_id": "toolu_01A09q90qw90lq917835lq9",
  "content": "Error: Found 3 matches for replacement text. Please provide more context to make a unique match.",
  "is_error": true
}
```

Zero matches gets an error result too, for example "Error: No match found for replacement. Please check your text and try again."